An event planner can nudge an oval around her slide with the keyboard, but the title next to it refuses to budge however many times she taps an arrow key. Her deck is in Claude Slides, the presentation template for Claude artifacts that every plan includes.

The difference lies in the kind of object. The arrow keys move a selected free-standing object, and holding Shift makes the steps smaller. For stacking order, ] brings the object to the front and [ sends it to the back, again for free-standing objects only. These keys are the same on Mac and Windows. When the arrow keys don't move an object, it's part of the slide's layout, which positions it for her. The fix is to ask Claude to move the title, for example by typing "Move the title lower on this slide."